More than 500 monthly invoices for 550 clients came out as a single batch when one business customer tested an AI agent on his complete billing file. He wanted to know if the whole set could be generated in one shot, and it could. Anthropic's customer story on Qonto reports the test, and adds that he was at that time considering bringing his entire client base over to Qonto. The tool he tried was Qonto's operator agent, which runs on Claude and handles high-frequency admin such as invoicing.